**To save time, I only run a new Agent Skill together with our whole production set. That's the realistic setup anyway. Good enough?**

You're running one of the two required test configurations. Evaluating a new Agent Skill alongside existing Skills is called coexistence testing, and it is needed. You also need evaluations in isolation, with the Skill alone. Before approving it for production, verify three things: triggering accuracy (it activates for the right queries and stays inactive for unrelated ones), output quality (its results are correct and useful), and the absence of regressions across your active Skill set. That last item means checking that the Skills already in production still perform as they did. Add the isolation run and keep the combined one.